**What to check before a request uses thinking**

Two questions arise when a Claude API request is going to use thinking. The first asks which display default is in effect, and the second asks which limits the request must respect because thinking is involved. On Claude Platform, both questions belong to the topic called thinking configuration, which is also where the `thinking` field and its values fit.